Expertise in a scientific field is only part of what Anthropic considers when a team asks for free API credits for research; credentials in AI count too. Institutional affiliation also matters, since the credits are designed for researchers who are attached to a research institution. A team preparing an application has reason to describe both kinds of credentials and its affiliation when applying to the AI for Science Program.